"Pair on a first task" is a pattern in the Claude Code champion kit for helping newcomers begin with Claude Code. The champion, an engineer who promotes the tool inside the team, offers a single fifteen-minute pairing session to anyone who is getting started. The reasoning is that one successful outcome on the newcomer's own code persuades more than any presentation. The cost is approximately fifteen minutes per person.